The volunteer who maintains a rowing club's website starts with "add a signup thing." Three messages later she mentions waitlists, and after that, boat capacity. The developer of the coding assistant she uses sees many sessions unfold this way.

With Claude Opus 4.8, ambiguous or underspecified requests that emerge bit by bit over several user turns tend to reduce token efficiency and sometimes performance. The model is more autonomous than prior models, so a clear, accurate, well-specified description at the outset helps maximize its performance and limits extra token use after user turns. The developer can prompt users for one complete brief:

```text
Add a signup page for Saturday sessions so coaches know crews in advance. Cap each boat at its seat count, waitlist anyone extra, and reuse the existing member login.
```

Claude Opus 4.8 then has the goal and the limits before it begins.